After two weeks of leave, veterinary clinic coordinator Amara returns to hundreds of unread Slack messages. Her usual method is to scroll every channel from the top and jot down anything that seems to need her, which takes most of a morning.

Claude Tag, Claude working in Slack through an `@Claude` mention, has a use case for this called "Catch up". It is meant for anyone, whatever their role. Claude summarizes a single thread, a whole channel, or what is waiting on the person asking. Amara can mention `@Claude` in the long scheduling thread and ask for a summary, then ask what is waiting on her. Catch up needs no connections, meaning no admin has to link outside tools to the channel. Like other Claude Tag use cases, it can also be set to run on a schedule.